**Which of an agent's tools can be asynchronous?**

Only the custom ones. An agent that mixes custom tools with other kinds can make the custom tools asynchronous and none of the rest. Changing provider does not alter this rule, nor does it take the feature away, since Microsoft Foundry, Vertex AI, Amazon Bedrock, Claude Platform on AWS and the Claude API all support it at general availability. Claude calls the feature async tools.